**I assumed the Cypress plugin for Claude was only a set of skills with no live connection to anything. Is that wrong?**

That assumption is mistaken. Besides its skills, the Cypress plugin in the Claude marketplace includes a connector named Cypress Cloud, and its listing says the connector connects to `mcp.cypress.io`. That address is the one endpoint the listing gives for the connector. Reaching Cypress Cloud is part of the plugin's stated purpose: it lets Claude see test results and use the data to manage a test suite, in addition to creating, updating and fixing Cypress tests.